**We're writing our own agent on the Claude Agent SDK and want each tool call permission-checked. My understanding is that the Ory Agent Plugin has a skill for exactly this. Correct?**

Correct. The Ory Agent Plugin for Claude Code includes a skill called ory-build-agent, which helps you build your own AI agent. As the skill's description puts it, the resulting agent does three things: it authenticates the user, it authorizes every tool call against Ory Permissions, and it records structured activity. The skill gets there by dropping `@ory/argus` directly into the Claude Agent SDK. The permission check you want is the authorization of each call against Ory Permissions.